`model_not_found` points at the `model` value in the definition of the Claude API's advisor tool (beta): the advisor model configured there, which the executor model would consult for guidance, is not available. `unavailable` has a similar name but a broader meaning, since it covers any advisor failure that lacks a more specific code. Both are `error_code` values within an `advisor_tool_result_error`. The request still succeeds, and the executor goes on without further advice.